**I'm porting a Claude Managed Agents service from Python to Go. Python has `client.beta.sessions.events.stream`, so I capitalized it to `Stream`. What's the right name?**

The Go SDK calls the event stream method `StreamEvents`. For a session's events in Managed Agents (beta), use `client.Beta.Sessions.Events.StreamEvents`; there the name `Stream` is wrong, even though Python and TypeScript use `stream`.

Session threads follow the same rule. Python's `client.beta.sessions.threads.events.stream` corresponds to `client.Beta.Sessions.Threads.Events.StreamEvents` in Go. The other session event methods do translate by capitalization alone: `list` becomes `List` and `send` becomes `Send`, so the streaming call is the one to fix in that group.